**Finding out which thinking blocks were dropped or let through**

To learn whether the Claude API discarded a thinking block, or passed an invalid one to the model, send `anthropic-beta: thinking-binding-controls-2026-08-01`. Responses from thinking-capable models such as `claude-sonnet-5-6` then carry a list next to `usage`, with no entries if neither event occurred. An entry looks like this:

```json
{"type": "thinking_dropped", "path": "messages.1.content.0", "reason": "prefix_binding_mismatch"}
```

Its `path` matches the location in your own request, whereas the "bound to a different conversation" 400 error can name a position lower than your array index. The list is named `input_transformations`.